**The thread id fields on cross-thread message events**

`agent.thread_message_sent` carries `to_session_thread_id`, which identifies the thread a message is addressed to. `agent.thread_message_received` carries `from_session_thread_id`, which identifies the thread a message came from. Both are Claude Managed Agents events for multiagent sessions, where messages pass between session threads. The field names follow the direction of the event: "sent" goes with "to", and "received" goes with "from".